The inventory-planner skill in Anthropic's Small Business plugin tells Claude to state the dollar total of proposed purchase orders (POs) before asking whether to draft them. Its sample prompt reads:

> Ferguson: 8 items, 640 units, USD 4,180. Watsco: 3 items, USD 2,290.
> Total USD 6,470 across two POs. Draft them?

The total comes ahead of the question because the owner is deciding about cash, and unit counts alone do not tell them what they need to know.